After a week of back-to-back recorded Grain calls, a freelance grant writer suspects she promised several people things she never wrote down, and she is unsure who still owes her documents. The Meeting Memory by Grain plugin in the Claude marketplace includes `what-do-i-owe` for this. Its listing says the component recovers open commitments from Grain meetings as a ledger with three parts: what the user owes, what others owe the user, and unowned loose ends. It is meant for questions such as those about the user's action items or promises. Her own promises would fall in the first part, the documents she is waiting on in the second, and tasks that nobody took on in the third.